Computer use on Claude Fable 5.2 (`claude-fable-5-2`) should be built on `computer_toolset_20260801`. The earlier tool, `computer_20251124`, returns a 400 with this model on all platforms other than Amazon Bedrock. Its rejection is one of four breaking changes relative to Claude Fable 5.1, so an agent carried forward from an older model needs its tool definition reviewed as part of the upgrade.